**Q: We already pull the audit log CSV from claude.ai. Isn't Anthropic's Compliance API just the same data over HTTP?**

It isn't, because the audit log export is significantly narrower in three ways. Its lookback window is capped. A CSV download is the only form of delivery. It also gives no access to chat, file, or project content. The Compliance API gives programmatic access to your organization's Activity Feed, and for Claude Enterprise organizations its content endpoints return claude.ai chats, files, and projects to a Compliance Access Key with the relevant scope. If you're building something that collects this data on an ongoing basis, standardize on the Compliance API.